**Q: A forum post claimed Claude's effort setting runs on all models but isn't eligible for zero data retention. True?**

Both halves are wrong. Effort, the Claude Platform parameter that controls how many tokens Claude spends on a response, is available on select models only. On the Claude API these include Claude Opus 5.6, Claude Sonnet 5.6 and Claude Haiku 5.5, among others, and the supported list differs by platform, so confirm your model on the platform you call. As for data handling, effort is eligible for zero data retention, with the qualification that restrictions apply to Covered Models. The feature is also eligible for HIPAA readiness.